An observatory's analysis agent on `claude-opus-5-5` lets Claude write code that calls the custom tool `stack_exposures` once per sky region. Each stack takes minutes. The astronomer-developer wants to reply "started" to each of those calls and deliver the images afterwards.

Replying early is what async tools on the Messages API do: a `tool_result` with `status: "running"` leaves a call open, and a later `tool_result` for the same call ends it. The pattern in which Claude's code makes the calls is programmatic tool calling, and a call made that way can't be async, even when the tool is a custom tool. The application has to check where each `stack_exposures` call came from and give code-made calls an ordinary final result, with no running status.

Programmatic tool calling is also among the features that have limits when combined with async tools, so those limits need checking before the two share a design.